**Our company is on Claude Enterprise. Is that enough to start using Claude Security, or does each person need something extra?**

The plan is only one of the requirements. Claude Security, the capability that continuously scans codebases for vulnerabilities and suggests patches for human review, is in beta for Enterprise plans. Your organization needs an active Claude Enterprise plan, and every person who will use Claude Security needs a seat that includes Claude Code. If your Enterprise plan is seat-based, there is one more condition: usage credits must also be turned on. Check all three before rollout: the active plan, a Claude Code seat for each user, and, on seat-based plans, usage credits.